Bringing a portfolio back to target is not always worth doing, since the tax cost can outweigh the benefit and drift that stays inside its bands needs no fix. Close calls are handled by showing the advisor the breakeven. No sell goes into the draft plan until pending contributions, withdrawals and required minimum distributions (RMDs) have been checked. These rules open the tax-aware Rebalance Prep step, Step 4 of portfolio-rebalance-review, which is one of the skills in Anthropic's Claude for Financial Advisors plugin.